**Q: My new rule is about something my extraction schema has no field for. Am I stuck?**

Not in the pipeline from the Claude Cookbook guide "Content policy enforcement with Claude". Its compiler reuses existing derived fields where they fit and can also create a new one. A derived field is a judgment that the model makes during extraction. For a rule about large sign-up bonuses, the compiler defined this field (judge text shortened):

```json
"signup_bonus_over_1000": {
  "type": ["boolean", "null"],
  "judge": "Look at the headline, body copy, and all text in the creative image. ...",
  "source_policy": "custom"
}
```

The definition has three parts: a type allowing true, false or null, a `judge` instruction in prose, and a `source_policy`. Rules that depend on such a field are marked `"uses_llm_fields": true`. The example policy is synthetic.